# Comparison: Files, Memory Documents and Memory Stores in the Compliance API Activity Feed

Files, agent memory documents and agent memory stores on the Claude API platform are logged under different names in the Compliance API activity feed, `GET /v1/compliance/activities`. The table compares the `activity_types[]` values.

| Event | File | Memory document | Memory store |
|---|---|---|---|
| Added | `platform_file_uploaded` | `platform_memory_created` | `platform_memory_store_created` |
| Changed | | `platform_memory_updated` | `platform_memory_store_updated` |
| Downloaded | `platform_file_content_downloaded` | | |
| Archived | | | `platform_memory_store_archived` |
| Deleted | `platform_file_deleted` | `platform_memory_deleted` | `platform_memory_store_deleted` |

File activities are tied to specific API calls. An upload is logged for POST /v1/files, a content download for GET /v1/files/{file_id}/content, and a deletion for DELETE /v1/files/{file_id}.

The two "updated" types for memory mean different things. For a memory document, the update concerns its content or its path. For a memory store, the update concerns its name, description or metadata. Someone looking for edits to what an agent memory document says should therefore filter on `platform_memory_updated`.

Deleting a store comes with a timing caveat. After `platform_memory_store_deleted` is recorded, removal of the memory content may complete asynchronously if the store is very large.

This request gathers deletions of all three kinds:

```http
GET /v1/compliance/activities?activity_types[]=platform_file_deleted&activity_types[]=platform_memory_deleted&activity_types[]=platform_memory_store_deleted
```

Keep requesting pages until `has_more` is `false`, because a page may hold fewer than `limit` activities when more remain.